Suppose an application calls Claude Mythos 5.2 at fast speed through the Messages API on the Claude API, and its developers want to rebuild it with Managed Agents. The higher output rate would not carry over, because on the Claude API neither Claude Mythos 5.2 nor Claude Fable 5.2 has it outside the Messages API. The Managed Agents choices there are Claude Opus 5.5 (available) and Claude Opus 5 (research preview, requested from your account manager). For either of those, `speed: "fast"` on the agent's model object switches on fast mode.